**Q: I'm just getting started with Anthropic's Terraform provider. If I look up an existing Workspace, what information can I actually get back about it?**

The `anthropic_workspace` data source returns ten read-only attributes. `id` and `name` identify the Workspace, `created_at` and `archived_at` hold its timestamps, and `display_color` is its color in the Anthropic Console. Two attributes relate to encryption: `compartment_id`, which identifies the Workspace's encryption compartment, and `external_key_id`, the ID of its customer-managed encryption key configuration. The remaining three are `tags` (user-defined key-value pairs), `user_profile_id` (the attached user profile, if any) and `data_residency`, a nested attribute holding the data residency configuration. To read them, you supply the one required argument, `workspace_id`.